To see whether a Claude Code session on a Claude Enterprise user's machine touched a file or the network, look at the tool calls and tool results, because those are the only places such activity appears. Anything that stayed on the device and never traveled to the Claude API, unsent local files included, leaves no record. The record in question is the Compliance API's local session transcript, which covers requests to Claude and Claude's replies rather than what occurred on the device.